**Request requirements for Claude Opus 5.6**

"Request requirements" is the part of the Claude Opus 5.6 migration guide that lists the request settings able to produce a 400 error on that model. The examples it covers include forced tool use, prefill, and sampling parameters. A developer who is changing an application's model ID to `claude-opus-5-6` can compare the existing request code against this list, since an earlier integration may use one of those settings.